SEP-2577, a Final Model Context Protocol (MCP) proposal created on 2026-04-14, deprecates three features of the core protocol. The first is Roots, which gives a server guidance about the directories or files it should operate on. The second is Sampling, through which a server requests LLM completions from the client. The third is Logging, which carries structured log messages from servers to clients. Wire-level behavior of all three is unchanged during the deprecation period.